Evaluating a company's performance, profitability, liquidity and valuation for investment analysis involves computing ratios and metrics from its financial statements. Anthropic's claude-cookbooks repository on GitHub includes a custom skill for Claude (a bundle of instructions, code and resources for a specific task) that does this work. Its heading reads "Financial Ratio Calculator Skill", its name is analyzing-financial-statements, and its definition file is `skills/custom_skills/analyzing-financial-statements/SKILL.md`.